# Reference: limits on a Claude Desktop on 3P export

An export is a zip file that a user of Claude Desktop on third-party (3P) creates on an old device and imports on a new one. Several limits decide what reaches the new device.

| Limit | Applies to | Result |
|---|---|---|
| 20 GB of data or 5,000,000 files | The whole export | Past either limit, whole sets of files are left out |
| 100 MB | One set of files, in versions before 6.6395.0 | A set that totals more is left out |
| 10,000 files and folders | One project folder | The files of a folder that holds more don't move |

A set means all of a project's files, all of a session's attached files, or all of a session's output files. Past the overall limit, the export drops the set with the largest total first. It can also drop an entire design or slide deck and name it on its last screen. Update the old device before exporting so that the 100 MB rule doesn't apply.

Location counts too. A project's folder must sit directly inside the **Projects** folder of the user's Claude files folder, by default `~/Claude/Projects`. When a project has several folders there, only the first folder's files move. Hidden files and symbolic links stay behind, and some files are renamed, such as `CLAUDE.md.txt`.

Designs and slide decks have a version floor: Claude Desktop 18.19841.0 or later on both devices. They move without comments, are imported if the administrator has turned on Design and Slides, and appear under **Artifacts**. To send Claude a comment from an imported item's own page, first continue the imported chat or task that made it.